A consultant is wiring an internal tool into the Claude Office add-in for a client. The tool's request headers need the gateway credential, which the client already stores per user. She wonders whether her service has to look it up and send it again.

It does not. Anthropic's claude-for-msft-365-install bootstrap guide explains that the add-in resolves `{{key}}` placeholders, in the `url` and `headers` values of an `mcp_servers` entry, against a merged config chain:

1. manifest params
2. extension attrs (per-user string attributes)
3. the bootstrap response (the JSON her endpoint returns)

Each layer overrides the one before it. If `gateway_token` is in the manifest, in an attr, or elsewhere in the bootstrap response, `{{gateway_token}}` resolves. She can write `{{gateway_token}}` in the entry's `headers` without echoing the value back. If her response did set `gateway_token`, that value would override the earlier layers.